Only the CRM's own task list can establish that an action item from a client's last meeting is finished. Without that confirmation the item's status is "unknown — pending CRM", and a meeting-notes source that says nothing about completion is no ground for marking it "done". Anthropic's Claude for Financial Advisors plugin gives Claude this instruction in its `/pre-meeting` skill, for the part of the prep doc titled Since We Last Met, which shows open items with assignee and status alongside notable correspondence.